In a courier-dispatch agent on Claude Sonnet 5.5, two things change mid-task: the backend's pickup cutoff time, and whatever the dispatcher types. The developer funnels both into `role: "system"` messages after the tool output, and the dispatcher's comments sometimes have no effect.

A value that comes from the operator, meaning the developer's own application, can go in a system message:

```json
{ "role": "system", "content": "The pickup cutoff is now 16:30." }
```

A user's words are riskier there. After tool results, Claude Sonnet 5.5 and Claude Haiku 5.5 can ignore them in a system message as a prompt injection. They go in a text block after the last `tool_result`, or in the next user message when a server tool has no result yet or the turn used programmatic tool calling.

Claude Sonnet 5.5 can also ignore the operator's own instructions and reminders if they follow every tool result, so send updates only when something has changed.